REVIEW.md in Anthropic's anthropic-sdk-rust repository marks as "Important" a new runtime check of an API response (including a model's tool input), or a new runtime type check of input the caller's types cover, where the code could go on without it. A clearer error for a value that would fail anyway, idiom and robustness are not accepted reasons. Exempt are a null check on an optional value, a value deciding a security or permission question, a tool runner parsing a model's tool input into the tool's declared type, and reading into an error body that may not be an object where the read would otherwise throw, its fields passing through as-is.